The Anthropic SDK for Java has a stated requirement of Java 8+, meaning Java 8 or any later version. The SDK is the library through which Java applications reach the Claude API. A project on Java 8 meets the requirement, as does a project on a newer Java release, while a version older than Java 8 falls below it.